**I've seen `cache_control` called on a text block in one Rust sample and on `params` in another. Which one is correct for Claude prompt caching?**

Both are valid in the Claude API Rust SDK (in beta). They differ in who picks the spot. On a block, you mark it yourself:

```rust
use anthropic::types::messages::{CacheControl, TextBlockParam};

let system = TextBlockParam::new(long_system_prompt).cache_control(CacheControl::ephemeral());
```

On the request, you mark no individual block, and the call caches up to the last cacheable block:

```rust
let params = params.cache_control(CacheControl::ephemeral());
```

Choose the block form when you want the marker on a particular piece of content, such as a long system prompt. Choose the request form when caching through the last cacheable block is what you need.